In July 2024, a cloud engineer at an online clothing store wanted to train a custom Claude model on product photos and descriptions. He needed to know where it ran, what it accepted and how to get in. At its July 10, 2024 preview launch, fine-tuning for Claude 3 Haiku in Amazon Bedrock, which creates a customized version of the model, was available in the US West (Oregon) AWS Region. It supported text-based fine-tuning with context lengths up to 32K tokens. His photos could not be used at launch, though Anthropic said it planned to introduce vision capabilities in the future. To request preview access, he could contact his AWS account team or submit a support ticket in the AWS Management Console. An update dated November 1, 2024, later announced general availability.